**Prompt review: asking Claude for an Excel investment model**

An analyst drafts this request to Claude:

```text
Build me a financial model for MediTech Solutions.
```

Claude can pull data from connected research platforms, apply a deal's parameters and return a working Excel model. The analyst then reviews the assumptions and edits in Excel with the formulas intact, instead of starting from an empty workbook. This draft gives Claude very little of what that job needs.

**Comment 1: the deal is missing.** Explain the opportunity, what the partners need to see, the key questions and the timeline. Give numbers: a $75M growth equity stake, entry at 3.6x annual recurring revenue (ARR), exit at 7.0x in year 5, $50M ARR growing 35%, and an 18% EBITDA margin.

**Comment 2: no data source has a job.** The example prompt in Claude Academy's financial modeling use case assigns one task to each connector. Daloopa is asked for historical revenue, EBITDA margins, customer metrics and growth rates. S&P Global is asked for public comparables with their trading multiples, growth rates and margin profiles. Box is asked for the firm's investment committee (IC) template, which becomes the model's structure.

**Comment 3: the deliverable is undefined.** Name the analyses and the formatting, as this shortened version of that prompt's last paragraph does:

```text
Create an Excel model with scenarios (base, upside, downside), sensitivity
analysis on growth and exit multiple, risk assessment focusing on customer
concentration, and a comps table showing where public companies trade.
Use an intentional color scheme, working formulas, frozen panes, and
conditional formatting.
```

A comps table lists comparable companies and their valuations, which lets the partners check the exit assumption against the public market.